A field technician at an energy utility leaves a laptop on a train. The on-call developer knows that the company's directory controls who joins and leaves its Claude Enterprise organization, and wonders whether a script can still do anything.

Two kinds of Admin API call work whichever single sign-on mode the organization uses: reads, and signing a member out everywhere (in beta). The first finds the member, shown here in the Python SDK with a `read:members` key:

```python
client = anthropic.Anthropic()

users = client.organization.users.list(email="technician@example.com")

for user in users:
    print(f"{user.id}: {user.email} ({user.role})")
```

After checking that the match is the right person, the developer sends the returned `id` to `POST /v1/organizations/users/{user_id}/sign_out` with the `write:members` scope. The technician should be signed out of the identity provider first, or whoever holds the laptop can sign in again through that session.